After agreeing on three trial requests for her invoice-formatting instructions, a bookkeeper named Ayesha asks where they will be kept and whether the pass-or-fail checks must be written now.

The skill-creator skill in Anthropic's claude-plugins-official repository saves test cases to `evals/evals.json`. The file has a `skill_name` and an `evals` array whose entries hold `id`, `prompt`, `expected_output` and `files`:

```json
{
  "skill_name": "example-skill",
  "evals": [
    {
      "id": 1,
      "prompt": "User's task prompt",
      "expected_output": "Description of expected result",
      "files": []
    }
  ]
}
```

The checks, called assertions, are not written yet. Claude is told to record just the prompts at this stage and to draft assertions in the next step, while the runs are in progress. The full schema, including the `assertions` field that gets added later, is in the skill's `references/schemas.md`.